Audit access, required insurance and the forum for disputes each get a column in the buy-side M&A contract review of Anthropic's claude-for-legal tabular-review skill. Audit access is `none`, `counterparty_may_audit_target`, `target_may_audit_counterparty` or `mutual`, under the id `audit_rights`. Required coverage is `none`, `general_liability`, `professional_liability`, `cyber`, `workers_comp` or `umbrella`, under `insurance_requirements`. Disputes are marked `litigation`, `arbitration_binding`, `arbitration_nonbinding`, `mediation_first` or `silent`, under `dispute_resolution`. All three are part of the schema named "M&A Diligence — Standard".